# How to export your Claude Science app chats with Claude Code

Claude Science has moved from a standalone desktop app into Claude, where it is in beta. Access to the standalone app ended on December 16, 2026 (January 8, 2027 for Enterprise), but your chats are still on the computer or server where you used it.

The first way to read them is to add them to Claude at claude.ai/move-claude-science. If you can't add them, and you're allowed to use Claude Code with those chats, Claude Code can read them and save them on your computer, along with copies of your files.

1. Fully quit the standalone app. On a server, run `claude-science stop`.
2. Start Claude Code on that same computer or server.
3. Paste the prompt below. If you started the app with `--data-dir` or `--config`, add your data folder's path to it.

```text
Export all my Claude Science app chats from the operon-cli.db files in ~/.claude-science/orgs, and in the data_dir of ~/.claude-science/config.toml if it has one, to Markdown in a new folder, and copy my saved files there under the names they have in the app, if my disk has room for them. Work from copies, including any -wal files, and don't change the originals. On Windows, you can read them with the built-in winsqlite3.dll.
```

The prompt asks for a new folder that holds the chats as Markdown and, if the disk has space, your saved files under their in-app names. Keep its instruction to work from copies, so that the originals stay unchanged.

Claude Code serves here as an export tool. Claude Science plugins don't work in Claude Code yet. To continue your research with Claude Science, use chats in Claude on the web or in the Claude desktop app.